The `tools` array of a Claude Agent SDK in-process MCP server determines which custom tools it holds, and it holds as many as you list. The server is created with `create_sdk_mcp_server` in Python or `createSdkMcpServer` in TypeScript and runs inside your application, not as a separate process. This Python server carries two tools previously defined with `@tool`, `get_temperature` and `get_precipitation_chance`:

```python
from claude_agent_sdk import create_sdk_mcp_server

weather_server = create_sdk_mcp_server(
    name="weather",
    version="1.0.0",
    tools=[get_temperature, get_precipitation_chance],
)
```